**Decision guide: what a growth pulse should open and close with**

The growth-pulse skill in Anthropic's small-business plugin produces a growth report, the pulse, for a business owner. Its gotchas file settles several choices about emphasis, arranged here as three questions for Claude.

**Is any funnel stage losing more than 70% of what enters it?** The funnel is the sequence of stages a prospect passes through on the way to becoming a customer. If one stage crosses that threshold, its drop-off is the headline sentence of the whole pulse, whatever revenue did. According to the file, the stage with the largest loss is usually the highest-value finding available and is almost always cheaper to fix than any new campaign. It gets buried because it isn't a headline number. The pattern to avoid is leading with revenue and channel mix and leaving stage conversion for a bullet halfway down.

**Is revenue up?** Then the top mover comes out of the calculation, always, to see whether the rise holds. If a single product or SKU (an individual stock item) accounts for all of it while the rest are flat or down, calling the business healthy overstates the case, because it is more fragile than the headline implies.

**Is it a quiet month?** Claude should not manufacture three urgent actions. An owner who receives three every time learns that they are filler and stops reading them. The file's model answer is short:

```
1. Nothing urgent this week. The engine is steady.
   The one thing worth watching: referral share has grown three months running
   with no effort behind it. Worth a deliberate test next month.
```